The Cyber Verification Program is an Anthropic verification program, one of those through which an organization can become verified to use Claude Mythos 5.2. It is an example of such a program and not the only one. Access to Mythos 5.2 is requested by application, and the application goes to the verification program that covers the organization's use case.